A senior developer is reviewing a junior colleague's Mac app for language tutoring, built on the Zoom Video SDK. Nowhere in the code can he find a single record of whether the user is currently in a call; each window guesses for itself. He wants a reference to cite in his review comment.

Among its important notes, the macOS Video SDK skill in the partner-built Zoom plugin for Claude says: "Keep app-level session state management explicit." Session state here means the app's own record of where it stands in a video session.

The skill's implementation path shows what that record spans. The app initializes the SDK and the event/delegate bridge, joins the session and activates media controls, maps participant/media events to desktop windows/views, and safely handles leave, shutdown and resource cleanup. His comment can quote the note and ask that this state be managed openly at the app level.